Three minutes after a prefix was cached for 5 minutes, a developer resends it to the Claude API with `"ttl": "1h"` added and the request reads the stored entry. How long does that entry now last? Its clock starts over at 5 minutes, not at one hour. In Claude prompt caching, reading an entry that was cached with a 5-minute TTL restarts that same 5-minute lifetime, and a `"ttl": "1h"` value on the reading request doesn't alter this.